Priyanka keeps the books for a small translation agency whose developers built an internal tool on Claude. At month end she wants to see how much the company spent on Claude each day, in dollars, so she can match the figures against a busy week in the project calendar.

The Claude API has an endpoint for this, called Get Cost Report. It returns a report of an organization's Claude API costs in USD, aggregated into daily buckets, meaning that the costs are totalled day by day. Her developer calls it with a GET request:

```
GET /v1/organizations/cost_report
```

Before building a lasting routine on it, the developer should know that Anthropic's documentation marks this endpoint "[Legacy]".